**Q: I change my custom system prompt partway through a session and nothing happens. I thought it was rendered fresh on each request? TypeScript Claude Agent SDK.**

Per-request rendering is no longer the default. Version 0.3.267 of the TypeScript Claude Agent SDK turned `systemPrompt` recording on by default, both for custom prompts and for appends. With recording on, a prompt change made mid-session takes effect at the next compaction, not on the next request. Your edit isn't lost; it is waiting for that compaction.

If your application depends on the prompt being rendered for each request, pass `snapshot: false`. That setting keeps per-request rendering, which is the behavior you remember.